**With Superpowers, can the code get written first and the tests added afterward?**

Not under its test-driven development practice. The Superpowers plugin for Claude Code enforces "red-green-refactor" cycles, and the rule within those cycles is that tests must fail before the implementation is written. The test comes first, it has to be seen failing, and only then does the implementation follow. The Claude marketplace listing names this cycle as one of the disciplined practices that the plugin enforces, alongside a four-phase debugging methodology and Socratic brainstorming sessions. Test-driven development is usually shortened to TDD in the plugin's description.